Sofia wrote down a company's reporting date six weeks ago and blocked out that afternoon. The company then moved the date. Another of her names released its numbers early, before the scheduled report.

Both problems are flagged in the notes of the catalyst-calendar skill, part of the equity-research plugin in Anthropic's anthropics/financial-services repository. The skill warns that earnings dates shift, so they should be verified closer to the date against company IR (investor relations) pages and Bloomberg/FactSet. It also names pre-announce risk, the chance that a company discloses news about results ahead of its scheduled report. The instruction is to track companies with a history of pre-announcing, whether positively or negatively. For Sofia, that means rechecking each date as it nears and keeping watch on the companies that have spoken early before.